The matter-workspace skill in the ip-legal plugin of Anthropic's claude-for-legal repository sets an order of work for Claude. First, Claude is told to read the practice-level profile at `~/.claude/plugins/config/claude-for-legal/ip-legal/CLAUDE.md`. It then dispatches on the first token of `$ARGUMENTS`, which selects `new`, `list`, `switch`, `close` or `none`. Finally, the skill instructs Claude to show the user what changed and to confirm before writing.